**`preflight` and `assess` on a live repository**

`preflight` and `assess`, two commands of the Code Modernization plugin, change no source file. That matters to anyone trying the plugin on a live repository. One side effect remains: preflight's smoke test compiles one file and, where there is a build system, restores and builds one small project. That build writes its output wherever the build normally does.